A developer for a real-estate listing service added a "View full listing" link to each property card shown in the chat. Clicking does nothing, whether he uses `<a target="_blank">` or `window.open`.

Both are blocked by the sandbox attribute on the iframe that holds an MCP app widget. The `build-mcp-app` skill, from the `mcp-server-dev` plugin, lists this among widget limits: a widget cannot open popups or navigate directly. For any outbound navigation, `app.openLink({url})` is required. It is a method of the `App` class from `@modelcontextprotocol/ext-apps` and runs from widget to host, opening the URL in a new tab. He replaces the anchor's behavior with a click handler that passes the listing's address as `url`:

```js
app.openLink({ url });
```